A data engineer named Yusuf needs one worker in his script to return a list of file names for the next step. It answers in paragraphs, so he has been picking names out with regular expressions.

Claude Code dynamic workflows, scripts that orchestrate subagents, have a direct option. Passing `schema` to `agent()` makes that subagent reply with JSON in the given shape rather than prose:

```javascript
const found = await agent('List every .ts file under src/routes/.', {
  schema: { type: 'object', required: ['files'], properties: { files: { type: 'array', items: { type: 'string' } } } },
})
```

Yusuf can then read `found.files` as an array.

Claude Code inspects the schema before launching the subagent. If it can prove that the schema contradicts itself, the call fails with an error naming the contradiction, and no subagent starts. One provable case is a key listed in `required` that `additionalProperties: false` rules out.